The engineers behind a warehouse planning assistant call Claude through Amazon Bedrock (bedrock-runtime), and all their code uses Converse. Long shift schedules sometimes end unfinished, so they want to continue those responses. One of their deployments runs in AWS GovCloud.

Claude's Resumable Messages feature, in beta with the header `resumption-2026-10-08`, resumes a turn through follow-up requests, but two limits affect this team.

First, on bedrock-runtime the feature works only through InvokeModel. Converse does not support it, so the calls that need resuming have to move to InvokeModel.

Second, the feature is not available in AWS GovCloud. That restriction applies to both Amazon Bedrock and Amazon Bedrock (bedrock-runtime), so switching between those two does not help the GovCloud deployment. The team should plan that deployment without Resumable Messages and adopt the feature only outside GovCloud.